# Checklist: settling Claude Code into a repo you use every day

These steps remove repeated work for a developer who returns to the same project with Claude Code.

1. **Give future sessions context.** Run `/init` once, early. It scans the project and writes `CLAUDE.md`, a file of build commands, architecture and conventions. Every later session loads it automatically. The step is worth doing in any repo that you will work in more than once.

2. **Stop approving the same commands.** Permission approvals end with the current session by default. To keep one, select "always allow" when prompted, list the pattern under `permissions.allow` in `.claude/settings.json`, or open `/permissions` for interactive management.

3. **Connect your issue tracker.** MCP links Claude Code to external tools, including GitHub, Linear, Slack, databases and observability stacks, and the tracker is a common first choice. Create `.mcp.json` at the project root or use `claude mcp add`. An entry names the server package and its environment variables, usually an auth token. Restart Claude Code and run `/mcp` to check that the server is connected.

4. **Return to earlier work.** `claude --continue` reopens the most recent session, and `claude --resume` shows a list to choose from. Sessions are kept locally for each project directory.

5. **Know how your copy updates.** Native installs update in the background, and `claude update` forces an update immediately. Homebrew and WinGet installs never update on their own, so run the command for your package manager periodically:

```
brew upgrade claude-code
winget upgrade Anthropic.ClaudeCode
```